**A new header showed up in my interceptor after upgrading**

*Funny one: our Java interceptor dumps request headers for debugging, and since leaving v2 of the Claude SDK the dump includes `anthropic-version`. We never add it. Did something start injecting it?*

The SDK was already adding that header, which names the Claude API version for the request. What moved is the timing. In v2, the backend attached the default `anthropic-version` after interceptors had run, so your dump never caught it. In the Java SDK version that uses API version `2026-10-21`, the client sets it before interceptors run, so they see it.

One warning follows from the new order. An interceptor that sets its own version must call `replaceHeaders`, because `putHeader` now adds a second value.